**Q: My agent runs whatever tool calls show up in a Claude response, no matter how generation ended. Is there a case where that's wrong?**

Yes. One such case is `stop_reason: "schema_enforcement_failed"`, which the Claude Messages API returns in the rare event that the output doesn't match your schema. When you see it, throw the whole response away and leave its tool calls unexecuted. Check the stop reason before your dispatcher touches `content`, as in this Python SDK snippet:

```python
if response.stop_reason == "schema_enforcement_failed":
    # Discard the response; run none of its tool calls
    response = None
```

Because this value is rare, you may not meet it during testing, so add the branch deliberately.